A security reviewer auditing an agent platform wants to know whether a misbehaving workload can tie up the egress proxy just by opening connections and staying silent. The platform uses srt-proxy, the standalone HTTP proxy mode of Anthropic's Sandbox Runtime, and the answer depends on the kind of connection. The memory and CPU a client can make the proxy spend are bounded by fixed limits, and so is the time a TLS-terminated CONNECT tunnel holds its slot with no request moving on it. Plain connections are the exception. They have no request-head deadline and no idle deadline, and their number is not capped. A client can keep one open indefinitely by sending nothing at all, or by sending half a request head and stopping there. The reviewer's report should list idle tunnels as time-limited and idle plain connections as not.